A tabletop role-playing companion has a Python backend and a TypeScript service, both using the beta message types of the Anthropic SDKs. A shared convention copies the same optional keys onto every turn, whoever is speaking. With Python SDK v2 and TypeScript SDK v1 installed, the type checkers object to player and narrator turns.

`BetaMessageParam` is now a union of `BetaUserMessageParam`, `BetaAssistantMessageParam` and `BetaSystemMessageParam`. In both languages, `clear_at` and `output_config` exist only on `BetaSystemMessageParam`, so a user or assistant message can't carry them. The fix is to set those two keys on system messages alone; TypeScript code also has to check `role` before reading either one.

The beta system type has a second peculiarity: its `content` is optional. Python code reads it with `message.get("content")` or first rules out the `"system"` role, and TypeScript code allows for `undefined`.